**Do people check Claude's work more carefully when it builds something, like code or a document? I'd assume the stakes make them stricter.**

Anthropic's data pointed the other way. The AI Fluency Index report, published February 23, 2026, compared 1,209 Claude.ai conversations that produced artifacts (code, documents, interactive tools and other outputs) with 8,621 that didn't. In the artifact group, description and delegation behaviors rose: users more often clarified their goal (+14.7 percentage points), specified a format (+14.5), provided examples (+13.4) and iterated (+9.7). All three discernment behaviors, the ones that evaluate Claude's output, fell: identifying missing context (-5.2), checking facts (-3.7) and questioning the reasoning (-3.1). These figures are correlational and count only what was visible inside the conversation.